# How to limit a moderation rule to one region (Claude Cookbook content policy pipeline, Python)

In the Claude Cookbook guide to content policy enforcement, a regional rule is built from a context schema and a `scope` condition. The ad-creative example below is synthetic and is not compliance guidance.

**1. Find the placement fact in the context schema.** The context schema lists facts that your platform already knows and passes in when it asks for a verdict; nothing is extracted for them. The ad example keeps four in `data/ad_creatives/context.json`: `country` (string), `state` (string or null), `channel` (`display`, `social`, `video`, `email`) and `advertiser_tier` (`managed`, `self_serve`).

**2. Put "for whom" in `scope`.** Scope can read placement context as well as fields extracted from the content, so it can mix `state` with `ad_category`:

```json
"scope": {"all": [
  {"field": "state", "op": "eq", "value": "NJ"},
  {"field": "ad_category", "op": "eq", "value": "gambling"}
]}
```

**3. Put "what is wrong" in `when`.** This condition reads extracted fields only, and it states the violation. A required element becomes a negation:

```json
"when": {"not": {"field": "disclaimer_text", "op": "regex", "value": "1-800-GAMBLER"}}
```

**4. Know the possible outcomes.** The engine function `evaluate_rule(rule, fields, context=None)` checks scope first. A false scope ends the evaluation with `out_of_scope`. A true or absent scope leads to `fired`, `clear` or `unknown`, according to whether `when` is true, false or undetermined.

**5. Plan for an unconfirmed scope.** Because `state` may be null, the engine sometimes cannot tell whether the rule applies. Only a definite pass is safe in that case: the outcome is `clear` when `when` is false, and `unknown` otherwise. The rule never fires on a scope it could not confirm.